# Troubleshooting: invalid fields when creating a vault credential (Claude API, beta)

When a call to `POST /v1/vaults/{vault_id}/credentials` for Managed Agents isn't accepted, compare the `auth` object with the field rules below.

## `mcp_oauth` credentials

**`expires_at` holds a time that has already passed.** This optional field states when `access_token` expires, and the value must be in the future. It also has to be an RFC 3339 date-time, such as `2030-06-01T12:00:00Z`.

**`client_secret` is missing from `refresh.token_endpoint_auth`.** That object describes how the client authenticates to the token endpoint, and two of its three types need a secret of 1–512 characters:

| `type` | How the client authenticates | `client_secret` |
|---|---|---|
| `"none"` | No client authentication | Not part of this type |
| `"client_secret_basic"` | HTTP Basic authentication | Required |
| `"client_secret_post"` | Secret in the POST body | Required |

## `environment_variable` credentials

**`secret_name` doesn't fit the pattern.** The environment variable's name must match `^[A-Z_][A-Z0-9_]*$` and be 1–255 characters long. So `api_key` breaks the rule through lowercase letters, `2FA_SEED` through its leading digit, and `API-KEY` through the hyphen, while `API_KEY` and `_TOKEN2` both fit. Settle on the name before creating the credential, because it can't be edited later.

**An `allowed_hosts` entry has the wrong shape.** Under `networking` of type `"limited"`, each entry is a bare hostname, an IPv4 address or a `*.` wildcard.

- `https://api.example.com` is a URL. Write `api.example.com`.
- `api.example.com:8443` includes a port, and `api.example.com/v1` includes a path. Drop both suffixes.
- An IPv6 address isn't accepted, whereas an IPv4 address such as `192.0.2.1` is.

**The host list is too long.** It stops at 16 entries. A wildcard such as `*.example.com` counts as one entry.